**Best Practices Summary for plugin commands**

The Best Practices Summary in `plugin-features-reference.md`, part of the plugin-dev plugin's command-development skill in anthropics/claude-plugins-official, lists eight things Claude Code plugin commands should do:

1. Use `${CLAUDE_PLUGIN_ROOT}` (the plugin directory's absolute path) for all plugin-internal paths.
2. Validate inputs early.
3. Document plugin structure.
4. Integrate with plugin components.
5. Provide helpful error messages.
6. Handle edge cases.
7. Keep commands focused.
8. Test across installations.